**Setting a token count for thinking on Claude Opus 5.6 isn't possible**

Can a developer assign Claude Opus 5.6 a number of thinking tokens, as on Claude Opus 4.6, 4.5 or 4.1? No. The Python SDK argument below, sent with `model="claude-opus-5-6"`, gets the request rejected with a 400 status:

```python
thinking={"type": "enabled", "budget_tokens": 10000},
```

The response reads `"thinking.type.enabled" is not supported for this model. Use "thinking.type.adaptive" and "output_config.effort" to control thinking behavior.` The rejected feature is the thinking budget: the `enabled` type together with `budget_tokens`.